**Skills enabled for your claude.ai account**

Enabling a skill for your claude.ai account makes a personal Claude Code skill, one otherwise kept in `~/.claude/skills/` on your machine, available in Cowork sessions, cloud sessions, and cloud threads in a project. You manage these skills at claude.ai/customize/skills/yours. One exception applies: some sessions in a self-hosted environment don't load your account's skills, so enabling a skill doesn't guarantee that it reaches those sessions.